A wildlife biologist returned from long leave, and IT switched her directory account back on. She still can't use Claude for Government, where her account shows as deactivated.

With directory provisioning connected, deactivating a user in the directory deactivates their linked Claude for Government account and releases its seat, unless provisioning refuses the deactivation. When she left, her seat was released. Reactivating a user in the directory reactivates the account only if a seat is free for them, so a lack of free seats would explain why she stayed deactivated.

The fix has an order. The organization owner first frees a seat for her. IT then deactivates her in the directory and reactivates her there, which brings the account back now that a seat is available.